**`bubblewrap` and `socat` as sandbox dependencies in the TypeScript Agent SDK**

`bubblewrap` and `socat` are examples of the tools that the TypeScript Agent SDK's command sandbox needs on Linux. The sandbox, which you turn on with `sandbox: { enabled: true }` in the options of `query()`, depends on platform support in general, and Linux adds this tool requirement on top. Setting `enabled: true` is therefore only part of the setup on a Linux machine: the host that runs the agent also has to provide tools like these two.